To find what Claude wrote in a Messages API response, read the blocks in `content`. Token counts sit under `usage`, as `input_tokens` and `output_tokens`. Three fields cover how generation ended: `stop_reason`, `stop_sequence`, and `stop_details`, and the last two are `null` in a normal `end_turn` reply, where Claude finished naturally. The message itself is identified by `id`, with `type` set to `"message"` and `role` set to `"assistant"`.

```json
{
  "id": "msg_01234",
  "type": "message",
  "role": "assistant",
  "content": [{"type": "text", "text": "Here's the answer to your question..."}],
  "stop_reason": "end_turn",
  "stop_sequence": null,
  "stop_details": null,
  "usage": {"input_tokens": 100, "output_tokens": 50}
}
```